A backend engineer at a real estate firm is building virtual house tours. The front-end team keeps asking her for the signed pass a visitor needs before entering a video session, and she wants to know which library produces it and how.

In the Next.js examples of the Zoom plugin, a partner-built Claude plugin in Anthropic's knowledge-work-plugins repository, the Zoom Video SDK session signature is a JWT (JSON Web Token) generated on the server with the `jsrsasign` library, imported as `KJUR`. The header names the HS256 algorithm, and the token is signed with the SDK secret:

```typescript
import KJUR from 'jsrsasign';

const header = { alg: 'HS256', typ: 'JWT' };

const signature = KJUR.jws.JWS.sign(
  'HS256',
  JSON.stringify(header),
  JSON.stringify(payload),
  process.env.ZOOM_SDK_SECRET!
);
```

Here `payload` is the object holding the session details. The App Router and Pages Router examples both use this same call.